One pasteable command line with a one-line reason for it: that is the last thing a user of the Code Modernization plugin gets from a status check, under the label "Next command". Above it are two other lines. One, "What is stale", reports out-of-date artifacts or "nothing". The other, "Where you are", states the furthest stage completed and its coverage. These three lines are the verdict that closes the `modernize-status` command.